A developer checking which Claude API features are compatible with zero data retention (ZDR) will find that clearing tool uses and clearing thinking from a conversation are covered. These edits happen in real time, and the feature that performs them, context editing, is listed as ZDR eligible. Covered Models are subject to restrictions on that eligibility. Context editing is in beta and uses the header `context-management-2025-06-27`.